**Should I count tokens myself while the chunks come in?**

*For a footer line in my Rust CLI, I'd like to show how many tokens Claude's streamed reply used. I was going to estimate from the length of the printed text, which feels hacky. Better way?*

Skip the estimate and read the real figure from the accumulated message. Open the stream with `accumulate()`, which makes the Claude API Rust SDK build the complete message as events arrive. After your printing loop, await `final_message()` and look at its `usage`:

```rust
let message = stream.final_message().await?;
println!("\n{} output tokens", message.usage.output_tokens);
```

The leading `\n` puts the count on its own line below text written with `print!`.